To see from a shell which rate-limit overrides a workspace has on Claude Platform on AWS, set six variables first: `AWS_REGION`, `WORKSPACE_ID`, `AWS_ACCESS_KEY_ID`, `AWS_SECRET_ACCESS_KEY`, `AWS_SESSION_TOKEN` and `ANTHROPIC_AWS_WORKSPACE_ID`. Then run:

```bash
curl https://aws-external-anthropic.$AWS_REGION.api.aws/v1/organizations/workspaces/$WORKSPACE_ID/rate_limits \
    -H 'anthropic-version: 2026-10-21' \
    --aws-sigv4 "aws:amz:$AWS_REGION:aws-external-anthropic" \
    --user "$AWS_ACCESS_KEY_ID:$AWS_SECRET_ACCESS_KEY" \
    -H "x-amz-security-token: $AWS_SESSION_TOKEN" \
    -H "anthropic-workspace-id: $ANTHROPIC_AWS_WORKSPACE_ID"
```

The region is used twice, once in the hostname and once in the signing argument. This SigV4-signed command calls the List Workspace Rate Limits endpoint.